**Q: Before I reschedule our agent's effort bump and tool addition around compaction, is there evidence that it changes output quality?**

Anthropic's August 2026 triage-agent test on Claude Sonnet 5 found little movement. It used an 80,000-token compaction trigger (the prompt size at which context gets summarized) and scored sessions out of 20 labels.

The three arms run on August 24 each averaged 14.2 labels: no changes, changes mid-session, and changes on the first request after the first compaction. The August 25 arm, which made the effort switch and tool addition on the request that triggered compaction, averaged 14.7. The samples were small, at five sessions per August 24 arm and six on August 25.